**`complianceReviewCases.update`**

On Claude Models on Google Cloud (Anthropic managed), the IAM permission `complianceReviewCases.update` authorizes sending a response to a Safety Case through the Safety Cases API. It maps to a single route:

```
POST /v1/compliance/review/cases/{id}/respond
```

A response closes the case. Of the predefined roles, `roles/claude.admin` has this permission, and `roles/claude.user` and `roles/claude.viewer` lack it.